**I upgraded @anthropic-ai/claude-agent-sdk and my import of unstable_v2_createSession broke. Did it move somewhere?**

It didn't move, it was deleted. The V2 session API of the TypeScript Agent SDK is no longer supported, and version 0.3.142 took it out of the package. That release removed three functions, `unstable_v2_createSession`, `unstable_v2_resumeSession` and `unstable_v2_prompt`, along with two types, `SDKSession` and `SDKSessionOptions`. Any import of those names fails from 0.3.142 onward.

You may still find Anthropic's documentation for V2, but it stays online only as a reference for people who maintain code on Agent SDK 0.2.x or earlier. The supported route for your upgraded project is the `query()` API with its session options.